**sql-queries: current date and time functions**

The sql-queries skill of Anthropic's Data Analyst plugin (anthropics/knowledge-work-plugins) lists how four SQL dialects get the current date and time. PostgreSQL, Snowflake and Redshift each have three entries, and BigQuery has two. Parentheses vary between dialects: `CURRENT_DATE` is shown bare for PostgreSQL and Redshift and with parentheses for Snowflake and BigQuery.

```sql
-- PostgreSQL
CURRENT_DATE, CURRENT_TIMESTAMP, NOW()
-- Snowflake
CURRENT_DATE(), CURRENT_TIMESTAMP(), SYSDATE()
-- BigQuery
CURRENT_DATE(), CURRENT_TIMESTAMP()
-- Redshift
CURRENT_DATE, GETDATE(), SYSDATE
```